A startup founder is drafting her plan for the year and wonders whether AI for programming will just get slightly better or change in kind. Her staffing and schedule depend on the guess.

In its 2026 Agentic Coding Trends Report, Anthropic predicted that the gains in 2026 would extend far beyond incremental improvements to existing tools or models. Two expectations made this concrete. First, Anthropic expected single agents, meaning individual AI systems doing coding work, to become coordinated teams of agents. Second, it said that tasks that took hours or days may be completed with minimal human intervention.

The wording matters for her plan: the report says "may," and it describes its predictions as reflections of what Anthropic was seeing with customers, not as certainties. She can treat the forecast as one scenario to plan around.